An HVAC installer using Zoho CRM asks which prospects are warmest. His deals all show recent activity, so he expects his leads to sort cleanly too.

Anthropic's Small Business plugin warns in `crm-of-record.md` that this expectation can fail. Zoho's last-touch field, `Last_Activity_Time`, can be null on every open lead while being populated on every deal. Where that holds, the recency and engagement dimensions of a lead score have nothing to rank on and the scores collapse. The file calls it the same flat-score failure HubSpot hit from a different direction.

In that case skills are told to do two things. They say the signals are empty rather than present the order of the list as a ranking, and they lean on the mailbox cross-check. The installer would learn that the CRM holds no activity dates for his leads, instead of treating the first name as the best one.